While preparing tools for a university lab, research assistant Malik created a revision of a skill by mistake through the Claude API. He wants that one revision gone and needs the call that targets it precisely.

He should use Delete Skill Version, the Claude API endpoint that deletes one version of a skill:

```
DELETE /v1/skills/{skill_id}/versions/{version}
```

The version to delete is identified by two path parameters. Malik substitutes the skill's identifier for `{skill_id}` and the mistaken version for `{version}`, then sends the request with the DELETE method. The path is identical to that of Get Skill Version, and only the HTTP method separates them: GET retrieves the version and DELETE deletes it. If he is unsure which version to name, `GET /v1/skills/{skill_id}/versions` lists the versions of the skill.